**Q: Our helper scripts already run fine in Claude Desktop. Surely there's nothing extra to do when we extend the Enterprise Admin Console to Claude Code in the terminal?**

There is an extra step, because a script that works in Claude Desktop can fail in the terminal. Two console fields in a Claude Desktop third-party (3P) organization are affected: the **Helper script** on the **Connection** page and the **OTLP headers helper script** on the **Telemetry & updates** page.

If you use either one, install it for Claude Code in the terminal. Treat that as a prerequisite to complete before you start managing Claude Code from the console. Organizations that use neither script can skip this requirement.